**Waiting will not revive a session stopped by an invalid web setting**

A web search or web fetch setting is checked twice in Claude Managed Agents (beta): once when the API accepts it, and again when the session first initializes the tool. Validity can lapse between the two checks. The session then returns to `idle` and makes no further attempt, so progress depends on the developer, who updates the session's tools with a corrected `web_search` or `web_fetch` setting and sends a fresh `user.message`. The event that signals this stop is `session.error`.